Claude starts answering in a Slack channel where it used to be silent: what could a repository-driven job have done? It may have cleared a stored `false`, which can turn Claude on, or cleared the `restrict` guest policy that keeps Claude from answering while a Slack guest is present. A third change, altering a guest policy, can cut off running sessions. These three checks belong before any sync of Claude Tag settings from version control with the Enterprise-only, beta Claude Tag API.